A drift detector at an esports league raises an alert: a Slack channel's Claude participation field went from empty to "mention only", and none of the league's services wrote to it. The on-call developer starts hunting for a rogue script.

There may be none. The Claude Tag API, in beta for Claude Enterprise organizations only, returns `null` for `reply_mode` when the channel stores no mode. A person may still have chosen a mode in Slack that wasn't stored, for example before the channel was set up. That mode applies all along, and a later read can return it in place of `null`:

```json
{"reply_mode": {"type": "mention_only"}}
```

So Claude's behavior need not have changed between the two reads. The detector should treat a move from `null` to a mode as possible without any API write, and it shouldn't record `null` as `automatic`.